# The `skillOverrides` setting

`skillOverrides` is a Claude Code setting that controls a skill's visibility from settings instead of from the skill's own frontmatter. It suits skills whose SKILL.md shouldn't be edited, such as ones checked into a shared project repo. Its reach has a limit: skills from plugins installed from a marketplace aren't affected by `skillOverrides`, and those are managed through `/plugin`.